A community theatre's agent tracks props, and the stage manager swears it lost a "brass lantern." The developer wants to send her co-maintainer only the steps that mention it, without hand-trimming a huge dump.

In the Console session viewer for Claude Managed Agents (sidebar: **Managed Agents** -> **Sessions**, for Developers and Admins only), the transcript is grouped by model request. It shows thinking, tool calls with their inputs and results, and streaming text.

She types "brass lantern" into the **Filter events** box, which matches on event ID, type, tool name or text. Pressing Enter steps from one match to the next. With the filter still active, copy or download-as-JSON exports just the filtered events. That cuts both ways: to export the whole transcript, she has to have no filter active.